Friday afternoon, the operations lead of a 3D-print troubleshooting bot discovers that the account its back end billed with was archived. He wants to disconnect every makerspace through the API right away and sort out the rest later.

Both parts of that plan need adjusting. The bot uses Linked billing, a beta Claude API feature in which customers pay through their own Claude organization, and the archived account was the app's operator service account. The unlink endpoint needs that archived account, so it can't do the job. Each linked customer is unlinked in the Claude Console, and that is the first recovery step.

Scheduling comes even earlier. A person with the Admin or Billing role at each makerspace has to link again, so he agrees on a time with them first. After unlinking, he creates and selects a new operator service account, and customers link again.